**Decision guide: break reminder or quiet hours in Claude?**

Claude has two optional controls for personal time boundaries, both in beta on Free, Pro, Max, and Ultra plans. The right one depends on what you want to watch.

**You lose track of how long you've used Claude today.** Pick a break reminder. Under Break reminders in Settings > Wellbeing (Settings > Time and focus in the older Settings layout), the dropdowns let you choose how much daily time with Claude passes before a nudge. When you reach that amount, Claude shows a reminder, and you can stop, snooze it, or dismiss it and keep going.

**You want particular times kept for something else.** Pick quiet hours. On the same settings page, under Quiet hours, click the days of the week that should be covered and choose the start and end times for those days. Opening Claude inside that window brings up a reminder that you set the time aside. You can choose "Continue" to proceed or come back later.

**You want Claude to be unusable after a certain point.** Neither control does this. They aren't hard locks, and you can always continue past them.

| | Break reminder | Quiet hours |
|---|---|---|
| What you choose | An amount of daily time | Days, plus start and end times |
| When you see it | On reaching that amount | On opening Claude during the window |
| How you keep going | Snooze it, or dismiss it | Choose "Continue" |